**The nCino MCP: how the connector is built**

The nCino MCP is a connector listed in the Claude marketplace. It links Claude to an nCino environment so that administrators can manage and troubleshoot their nCino configuration by talking to Claude instead of clicking through the console. MCP stands for Model Context Protocol, the open protocol on which the connector is built.

Its design can be described in three parts, as the marketplace listing presents them.

*The protocol.* The nCino MCP is built on the open Model Context Protocol, and it connects with no custom integration code. An administrator does not have to write an integration to join Claude to nCino.

*The tools.* Rather than offering a separate tool for each job, the connector exposes only two, named `search` and `execute`. Between them, these tools discover the underlying nCino capabilities and invoke them. The listing draws a practical consequence from this arrangement: when new capabilities appear, they become available without reinstalling the connector.

*The sign-in.* Authentication uses the user's own nCino identity. The mechanism is OAuth 2.0, with dynamic client registration and PKCE.

In summary, the nCino MCP is a Model Context Protocol connector that authenticates with an nCino identity over OAuth 2.0, reaches nCino capabilities through `search` and `execute`, and lets an administrator handle configuration work in conversation with Claude.